The Grafana Cloud plugin is an entry in the Claude plugin marketplace. Its listing describes it as a "Hosted MCP server for AI-assisted Grafana Cloud observability" and states that no local installation is required. MCP stands for Model Context Protocol. The server is hosted, so a person who adds the plugin to Claude does not install that server on their own machine.